Handed the job of writing a maintenance calendar, a new hire at an e-bike repair network reaches the entry for Claude's private link to the parts-ordering tools and finds it blank. The certificate and secret date from launch day, and the container images aren't pinned.

An MCP tunnel on Claude Platform (research preview) needs this recurring care:

- **Credentials.** Rotate both the server certificate and the tunnel token on a regular schedule. If compromise is suspected, rotate immediately and don't wait for the next planned date.
- **Releases.** Track new proxy releases so that the images stay updated.
- **Pinning.** Pin images by SHA-256 digest.

The calendar therefore gets one repeating entry for rotating the certificate and token, and another for checking proxy releases and updating the pinned digest. Suspected compromise also triggers the full breach response, which starts with stopping the tunnel stack.